# Why device AWS credentials never reach the SSH host

Custom headers set in `inferenceCustomHeaders` reach an SSH host, and so do the telemetry collector's endpoint and headers, but the AWS credentials on the user's device do not. The host learns only a profile name and the AWS files' folder, and the Claude Code engine authenticates with its own matching profile there. The AWS Region comes from the Claude Desktop configuration. This is how Claude Desktop (7.37095.0 or later, with a Linux or macOS host) handles a named AWS profile for SSH remote sessions on Amazon Bedrock.